An MCP allowlist deployed by itself in Claude Code is not the final word, since a user can widen it from `~/.claude/settings.json` or any other settings file. An organization that wants an approved catalog, where users add servers from a published list and anything else is blocked (apart from servers that skip the allowlist), needs two keys side by side in a managed settings source. The first is the list, `allowedMcpServers`. The second, which stops users from extending that list, is `allowManagedMcpServersOnly` with the value `true`.